Developers who want to pick a github.com repository as they start a session in a Claude Code self-hosted environment (a public beta on Team and Enterprise plans that executes cloud sessions on the organization's own hosts) depend on two pieces of setup. Each developer must have their own GitHub connection. In addition, someone holding the Owner role must go to https://claude.ai/admin-settings/connectors and switch on the GitHub connector.